A financial-research agent sometimes works until the API's time allowance runs out. Its developer treats that only as an error, discards the job, and starts again.

Resumable Messages, a Claude Messages API beta (header `resumption-2026-10-08`), changes that handling. The server timeout is how long the API works on one request, 60 minutes by default. With the feature enabled, a request that reaches it ends in a 200 response with `stop_reason: "server_timeout"`, sometimes earlier than the set value.

The agent should therefore check the stop reason on successful responses. If the response has a resumption token, the agent resumes it exactly as it resumes a `max_tokens` stop. The error path stays in the code for two cases: a `timeout_error` response arrives only when the request has no new output or the API can't stop it cleanly.